**Comparing CA fingerprints** is step 2 of the cleanup after a wrong Claude Enterprise MCP tunnel domain or ID, done when another tunnel (the wrong tunnel) is involved. Print the certificate authority (CA) fingerprint of the corrected install and of the wrong tunnel's installs, stopped ones included, using each install's own name. When another install on the wrong tunnel prints the same fingerprint, keep the corrected install's CA on that tunnel. Research preview tunnels need release 3.0.0 or later for this procedure.